`client.Beta` is the part of the Anthropic C# SDK client that holds the Managed Agents methods. Each resource hangs off it: `client.Beta.Agents` for agents, `client.Beta.Environments` for environments and `client.Beta.Sessions` for sessions. These methods attach the required beta header on their own, so the calling code does not set it.

```csharp
using Anthropic.Models.Beta.Sessions;

var session = await client.Beta.Sessions.Create(new()
{
    Agent = agent.ID,
    EnvironmentID = environment.ID,
});
```

Here `agent` and `environment` are objects returned by earlier create calls.